`container` can appear on a Claude API response when code execution runs, and that covers the dynamic filtering performed by the web tools as well. In a manual loop (one where your code sends each request), its arrival creates an obligation: pass the latest `container.id` you have received as the `container` parameter on every later request. Some later responses may have no `container` at all. In that case, keep the stored ID and continue sending it.